Two skills accompany the connection between Claude and the hosted Functionize MCP server, bundled so that Claude can drive the server well. Their names are `functionize-prompting` and `functionize`. The package that ships this pair of skills is the Functionize MCP plugin, which is listed on claude.com in the Claude marketplace.